Writing her first helper file for Claude Code, a data engineer called Mei stops at the line that picks a model. She isn't sure whether to type a short name, an exact version, or something meaning "same as my chat."

All three are valid in the `model` field of a subagent definition, the file that describes a specialized assistant Claude can delegate to:

* A model alias: `sonnet`, `opus`, `haiku`, or `fable`.
* A full model ID that the `--model` flag accepts, for example `claude-opus-5-5` or `claude-sonnet-5`.
* `inherit`, which means the main conversation's model. For a nested subagent, one started by another subagent, it means the spawning subagent's model.

Mei wants an exact version, so she writes the full ID:

```yaml
---
name: schema-checker
description: Checks table schemas for inconsistencies
model: claude-sonnet-5
---
```